**`sshConfigs`**

`sshConfigs` ("SSH connections") is an object-array key in Claude Desktop on 3P (third-party) managed configuration, supported since version 2.42304.0. It offers SSH connections to everyone in Code's environment menu. In Code, users can select these connections but cannot edit or remove them, and they can still add connections of their own. Every connection is checked against `sshHostAllowlist`, the list of permitted SSH hosts. While that list allows no host, Code offers none of them.